Under the heading "Content-SEO Integration", the content-creation skill of Anthropic's marketing plugin gives advice on making content serve search. It tells writers to aim for comprehensive coverage of a topic, on the stated ground that search engines reward depth. It suggests answering related questions and checking "People Also Ask" for ideas. It also advises updating and refreshing high-performing content regularly. The plugin lives in the knowledge-work-plugins GitHub repository.